Every turn of one long chat in a mystery-dinner planning app hits the same detour: the first model declines, then the backup answers. The app uses client-side fallback, the beta SDK middleware that retries refusals on a list of models, but nothing remembers the earlier handover.

A state object supplies the memory. The app creates one per conversation and passes it with each request. It records the model that took over, so later turns skip the one that declined. In Python:

```python
from anthropic import Anthropic, BetaFallbackState, BetaRefusalFallbackMiddleware

client = Anthropic(
    middleware=[BetaRefusalFallbackMiddleware([{"model": "claude-opus-4-8"}])],
)
state = BetaFallbackState()

with state:
    response = client.beta.messages.create(
        model="claude-opus-5-5",
        max_tokens=1024,
        messages=[{"role": "user", "content": "Plot the clues for act two."}],
    )
```

The next turn of this chat goes inside `with state:` using the same object, while a different host's chat gets a new `BetaFallbackState()`.